**I set a budget on a Claude Managed Agents session and it finished slightly above the cap. Is that a bug?**

That is expected behavior. A session budget works as a gate in front of each model request. Before a request goes out, the platform checks whether the consumed list cost (usage priced at public list rates) has reached the cap, and pauses the thread if it has. A request that starts under the cap and crosses it is allowed to complete. The overshoot from this is at most one model request per running thread. Sessions with async tools can go further over, since open scripts and calls can continue. Plan on the budget bounding new work; it isn't an exact stopping point.